# Sharing a session transcript from a Claude Code survey

Claude Code sometimes asks, through a survey prompt such as the session quality survey, whether you will share your session transcript. What happens after you agree depends on how the session is set up. Ordinarily the transcript is uploaded to Anthropic. In three situations Claude Code writes a local archive instead: when you use a third-party provider, when the session runs through the Claude apps gateway, and when no Anthropic credentials are available.

An upload has a size ceiling of 8 MiB. A long session can exceed it, and Claude Code responds by dropping parts of the share progressively to find a version that fits. A share that doesn't complete ends in one line:

```text
Couldn't share the transcript.
```

For an upload, that line has two possible explanations: no reduced version could be sent, or a network or server error interrupted the transfer. For a local archive, it means Claude Code was unable to write the archive.

The way forward is the `/feedback` command, which sends the transcript together with your description of what happened. If other requests are failing at the same time, check your network connection as well.

`/feedback` has its own failure message, which is easy to confuse with the first. A message beginning `Couldn't send feedback` comes from the dialog that `/feedback`, `/bug` and `/share` open, and it says that the feedback service never confirmed your report. Assume such a report was not received.